Rerunning a report costs nothing once its definition has been saved, and saving works even when no scheduler is available to trigger the run. For that reason the definition should be stored in both situations, scheduled or not. The model to follow is `report-builder`'s saved-reports pattern, which deals honestly with a read-only folder too. This recommendation is made in `shared/chain-seams.md`, the chain-seams guide of Anthropic's Small Business plugin.